**Where automatic prompt caching places its breakpoint**

Automatic prompt caching on the Claude API, enabled by a top-level `cache_control` field, sets its cache breakpoint on the request's last block. A breakpoint marks how much of the prompt gets cached. Because of that placement, automatic caching alone is not enough when requests have only a static part of the prompt in common. Such traffic needs an explicit breakpoint at the end of the static content, for example on a fixed system prompt in Python:

```python
system = [{"type": "text", "text": prompt, "cache_control": {"type": "ephemeral"}}]
```